**Five mistaken assumptions about Claude Opus 4.7 and the current Claude lineup**

**"Thinking on Claude Opus 4.7 is the `budget_tokens` mode."** That describes extended thinking, the manual mode of earlier models. Claude Opus 4.7 uses adaptive thinking: the model decides how much to think, and the effort parameter steers it.

**"Every model defaults to the same effort."** On the Claude API, Claude Opus 4.7 and Claude Fable 5.2 default to `high`. Claude Sonnet 5.6 and Claude Haiku 5.5 default to `medium`.

**"Adaptive thinking is always on everywhere."** Claude Fable 5.2 and Claude Sonnet 5.6 have always-on adaptive thinking. Claude Opus 4.7 and Claude Haiku 5.5 are listed as adaptive without the always-on label.

**"A higher price buys a larger window or fresher knowledge."** Per million tokens (input / output), Claude Fable 5.2 costs $8 / $40, Claude Sonnet 5.6 costs $2 / $10, and Claude Haiku 5.5 starts from $0.10 / $0.50. All three have a 1M-token context window and 128K max output on the synchronous Messages API. The reliable knowledge cutoff, the date through which a model's knowledge is most extensive and reliable, is June 2026 for both Claude Fable 5.2 and Claude Haiku 5.5, while Claude Sonnet 5.6 reaches October 2026. Claude Opus 4.7 is earlier than all of them, with January 2026 as both its reliable knowledge cutoff and its training data cutoff.

**"A million tokens is always about 750k words."** That figure holds for models before Claude Opus 4.7. The current tokenizer, which Claude Opus 4.7 introduced, puts roughly 555k words, or 2.5M Unicode characters, into 1M tokens.